**Questions an Enterprise administrator asks about the Claude Tag API**

*What would our people actually see in Slack?*
They would see Claude Tag, which is Claude acting as a colleague. A person mentions Claude in a channel, and the reply arrives in the thread.

*Why is there an API for it?*
Configuring channels by hand stops being practical once each new project brings another channel that wants its own instructions. The Claude Tag API hands that work to your own systems. They can change and audit the settings of Slack channels and workspaces, and they can control what Claude has access to in each.

*Can every customer call it?*
No. The API is in beta, and only Claude Enterprise organizations have it.

*Which jobs suit it?*
Five are typical: enabling Claude only in channels you have approved, storing the configuration in version control, managing Claude Tag through Terraform, auditing the settings, and letting a script equip a channel with its tools.

*Does it replace claude.ai for administration?*
Not entirely. Certain tasks remain in claude.ai, and connecting a Slack workspace is one of them.

*Who issues the credentials?*
The organization's primary owner creates an Enterprise Admin API key. Reading requires the `read:claude_tag` scope on that key, and making changes requires `write:claude_tag` in addition.

*What has to exist before the first request?*
Besides the key, Claude Tag must already be set up with one or more Slack workspaces or an Enterprise Grid.